**Q: Our MCP server publishes a prompt called `my-prompt`. What's the shortest way to send it to Claude from Python?**

Fetch the prompt from the server and convert each of its messages with `mcp_message`, one of the Anthropic Python SDK's Model Context Protocol (MCP) helpers. They require `pip install anthropic[mcp]` and Python 3.10+. In this example, `client` is an `AsyncAnthropic` client and `mcp_client` is an initialized MCP `ClientSession`:

```python
from anthropic.lib.tools.mcp import mcp_message

prompt = await mcp_client.get_prompt(name="my-prompt")
response = await client.beta.messages.create(
    model="claude-sonnet-5-6",
    max_tokens=1024,
    messages=[mcp_message(m) for m in prompt.messages],
)
```

The list comprehension turns every entry in `prompt.messages` into an Anthropic API message, and the result goes straight into the `messages` parameter of `client.beta.messages.create(...)`.